**Q: Our app parses the model's thinking output. What should we check when going from Claude Opus 4.8 to Claude Fable 5.2, and how do we get something readable to show people?**

Check that any code parsing the `thinking` field treats it as display text only. On Claude Fable 5.2, that text is something to show, so program logic shouldn't depend on what you extract from it.

For readable output, set `thinking.display` to `"summarized"` in the Messages API request. Claude Fable 5.2 then returns readable summaries in its `thinking` blocks, the content blocks that carry the model's reasoning. Find those blocks by their `type`, because a response can contain `thinking` blocks before its `text` blocks.